**Q: What should our account managers screen for before referring a company to apply to Anthropic for ZDR?**

A: Check three conditions, and all of them must hold for an end customer to apply for zero data retention (ZDR) on Claude Platform:

- It's an established company that Anthropic can verify from public records.
- It has a direct agreement with you, the vendor.
- It uses your product for its own internal business use.

A company that meets two of the three isn't who the application is for. Beyond those conditions, refer a customer and send it an enrollment link only if it needs ZDR and is likely to qualify.